A developer at a machining company has installed Claude for Manufacturing, a plugin in the GitHub repository anthropics/claude-plugins-official, and wants to know how the output of one skill reaches the next without getting mangled. She has read the individual skills and still cannot see where the data format between them is fixed.

It is fixed in the files under `shared/contracts/`, which the plugin calls handoff contracts. Each file defines the shape of data that one skill emits and another skill consumes. The folder's README states its premise this way: "A chain is not its steps. It is the joins between them, and the joins are where the wrong answers live." A chain here is a sequence of skills passing work along. To check a handoff, she opens the contract for that join, such as `ncr.md` or `intake-form.md`.